**Where the MCP Inspector's secrets file is located**

With no related variables set, the MCP Inspector's file-based secret store is `~/.mcp-inspector/secrets.json`. Defining the storage directory `MCP_STORAGE_DIR` moves the default to `secrets.json` within that directory. To choose an exact path regardless of either default, set `MCP_INSPECTOR_SECRET_FILE`, a variable read by the web, CLI and TUI clients and by the experimental `mcpdo` connection client.